Where community legal skills come from, which ones get recommended, and which ones are already installed are each tracked separately in the Legal Builder Hub plugin of Anthropic's claude-for-legal repository. The GitHub repositories or URLs that supply skills are called watched registries. Recommendations draw on the in-scope practice areas held in the practice profile. The record of plugins and skills installed through the hub, including each install source, is the installed starter pack.